To shrink the bill for a code-review bot, a developer assumes he must move to a smaller Claude model, and he drops the more capable ones from his shortlist.

That shortlist may exclude the winner. On Claude Platform, cost depends on both the model tier and effort, a setting that runs from low to high and raises cost within a tier. The cheapest configuration is frequently a stronger model at lower effort. A stronger model tends to spend fewer tokens on the same task, so it can win on cost as well as score. This is a measured direction and not a fixed magnitude, so no set discount can be assumed.

He should keep the stronger tiers on the list, run them at low effort on the code-review eval, and compare measured cost and score with those of the smaller models.